The office administrator at a plumbing firm files every financial spreadsheet in one folder. He needs to know what the cash forecast file will be called and what tabs it holds.

The cash-flow-snapshot skill in Anthropic's small-business plugin always produces an XLSX workbook. It tells Claude to read `xlsx/SKILL.md` first and then build three sheets. Summary holds the 30/60/90-day forecast table with confidence bands. Detail holds all transactions grouped by window. Risks lists the flagged risks, each with its dollar impact and the window it affects. The file is saved under a dated name:

```
cash-flow-snapshot-[YYYY-MM-DD].xlsx
```

To see how much money a warning involves and whether it falls in the 0–30, 31–60 or 61–90 day window, he opens the Risks sheet.